**Token file or fetch in code: which one for getting an Idira SWA token into the Anthropic SDK?**

Both work for Idira Secure Workload Access (SWA). In the file approach, spiffe-helper keeps a current JWT-SVID (the short-lived JWT carrying your workload's SPIFFE ID) in a file, and the SDK reads it. The caution is access: any process that can read that file can call the Claude API as your workload, so make it readable by the workload alone. Choose a token provider when your application's own code should fetch the JWT-SVID. A token provider is a function you pass to the SDK that gets the token from the SWA Agent. It needs a third-party SPIFFE library and isn't available in every language.